The parser at a weather-analytics company is strict: it maps each incoming security record onto fixed enums and discards anything that doesn't fit. Its author asks whether the values seen so far can be treated as the complete set.

They can't. New values can appear in the `control`, `action`, and `status` fields of Security posture activities from the Compliance API Activity Feed. A pipeline feeding a security information and event management (SIEM) system should not drop an activity because a rule doesn't list its value.

The cost of dropping is concrete: a new `action` value can record an acceptance of risk. This sample rule has no condition on `action`, so an unfamiliar `action` value doesn't exclude an activity, but the rule sees only what was stored:

```sql
type == "org_security_control_attestation_updated"
AND status == "accepted_risk"
AND actor.type != "system_actor"
```

The author changes the parser to keep activities with unrecognized values.